A group of agents manages a news site's publishing queue and shares a notes file. Over a year it has filled with warnings such as "never retry," several of which no human remembers writing. In a Claude Fable 5.2 trial, routine posts sit waiting for approvals nobody asked for.

Memory files, notes and instruction files gather cautions as time passes, and the model may have authored some itself. Claude Fable 5.2 follows instructions closely and reads "never" as absolute, so stale warnings can stall work.

Before migrating, the team deletes each caution whose reason has expired. Absolute rules worth keeping get rewritten to state their scope and reason, so an agent can tell when and why a rule applies. For a system that is already stuck, like this trial, a restart with trimmed memory and notes is worth considering. The team retains its own confirmation step for risky or irreversible actions.